**GPLv3 section 2: conveying to others who work for the licensee**

Section 2 of the GNU General Public License v3.0, reproduced for FFmpeg 7.0.2 in THIRD_PARTY_NOTICES.md of anthropics/skills, lets a licensee convey (pass copies of) covered works to others for the sole purpose of having them make modifications exclusively for the licensee or provide facilities for running the works. The licensee must comply with the license in conveying all material whose copyright they do not control. The other parties must act exclusively on the licensee's behalf, under the licensee's direction and control, on terms that prohibit copying the licensee's copyrighted material outside that relationship.